**Redirect status after the POST form that adds Sign in with Claude to an account: 307 OK? Anything needed in CSP?**

Use 302 or 303. A 307 redirect passes the form's contents along to the destination, so it's the wrong status for the form that lets a logged-in user add Claude as a login method in Sign in with Claude (beta).

On the Content Security Policy (CSP) side, a change is needed only if your policy has a `form-action` directive. In that case, add `https://auth.claude.com` to the directive's list:

```text
Content-Security-Policy: form-action 'self' https://auth.claude.com
```